# Troubleshooting: 400 errors after switching to Claude Sonnet 5.6

These entries cover Messages API requests that worked on an earlier model and fail on `claude-sonnet-5-6`.

**`tool_choice: type "tool" and "any" are not supported for this model.`**
The request forces a tool call. Claude Sonnet 5.6 rejects `tool_choice` types `any` and `tool`, and the token counting endpoint rejects them too. Code from Claude Sonnet 5, Sonnet 4.6, Sonnet 4.5, Sonnet 4, Haiku 5.5 or Haiku 4.5 can hit this. Send `{"type": "auto"}` instead.

**`This model does not support assistant message prefill. The conversation must end with a user message.`**
A prefill is a final assistant turn that your code writes for the model to continue. Claude Sonnet 5.6 refuses it, which breaks code from Claude Sonnet 4.5, Sonnet 4 or Haiku 4.5.

**A 400 error on a request with sampling parameters.**
Search the body for `temperature`, `top_p` and `top_k`. The presence of any one causes the error on Claude Sonnet 5.6, even at its default value. Delete them and steer through the prompt. On API versions before `2026-10-21`, only a non-default value, or `temperature` sent together with `top_p`, causes the error.

**A "bound to a different conversation" error.**
When a thinking block is sent back, the API runs a prefix check: the system prompt, tools and earlier messages before the block must be unchanged. By default, a failed check returns this 400 error. An append-only history avoids it. When an edit is unavoidable, send the `thinking-binding-controls-2026-08-01` beta header and include this setting until the conversation ends:

```json
"thinking": {
  "type": "adaptive",
  "block_binding": { "prefix_mismatch_behavior": "drop_block" }
}
```